**Q: We have lots of repositories. Which one should we pick first for bringing agents into our development process, and how should we prepare it?**

Anthropic's "The path to an AI-native SDLC" (December 17, 2026) recommends starting with a repo where it's easier for Claude to act with full context. Its example is a repo with a corrected and merged repo map and a short, shared `CLAUDE.md` file. Make sure you can track all sessions in that repo, so the team can produce evals to iterate downstream; evals are test cases that define correct results for your team. The authors add that Claude should be able to connect to the tools your coding team uses, whether those are internal tools or third-party plugins.